Hiroshi is trimming his runner image to a minimal base and copying in the company's certificate file as root. He'd like a checklist before he removes packages that certificate handling might depend on.

He runs a Claude Code self-hosted environment (public beta, Team and Enterprise plans) with `GIT_SSL_CAINFO` set and Anthropic-managed git, which routes session git through Anthropic. On v2.1.283 or later, the runner builds a per-session certificate file to check Anthropic-managed git against, and that file has two inputs.

The first is a system CA bundle on the runner host, at `/etc/ssl/certs/ca-certificates.crt` or `/etc/pki/tls/certs/ca-bundle.crt`. The second is the file that `GIT_SSL_CAINFO` names, which must be readable by the runner's user, hold PEM `CERTIFICATE` blocks, and be at most 1 MiB. Hiroshi therefore keeps one of the two bundle paths in the image and checks the permissions, format and size of his own file.